**How can my agent loop detect that Claude Fable 5.2 has gone quiet on the user?**

Count silent steps in your harness, the code that runs the tool-calling loop. A step is silent when it gives the user nothing to read, meaning it has no `text` block and no `thinking` block that contains text. Track how many such steps occur consecutively, and append a reminder to update the user once several pass in a row.

The count depends on `thinking.display`. At the default, `"omitted"`, every `thinking` block is empty, including the progress updates that Claude Fable 5.2 writes between tool calls. Count with `"summarized"` or with `"updates"` (beta, `thinking-display-updates-2026-08-18` header). The reminder is sent as a turn-scoped system message (beta), so your platform must support mid-conversation system messages.